**Q: Quick shell checks for a Claude Code command file? Want to catch an unclosed frontmatter block.**

Count the `---` markers. YAML frontmatter opens and closes with a `---` line, so the testing guide in the command-development skill (plugin-dev plugin, Anthropic's claude-plugins-official repository) looks at the first 20 lines and expects a count of 2. The same guide pairs that with a listing that confirms the `.md` extension and a test that confirms the file is in the right place, printing "Found" or "Missing".

```bash
# Check for closing frontmatter marker
head -n 20 .claude/commands/my-command.md | grep -c "^---" # Should be 2

# Verify file has .md extension
ls .claude/commands/*.md

# Check file is in correct location
test -f .claude/commands/my-command.md && echo "Found" || echo "Missing"
```